**Q: Auditors may ask for notes that Security posture now hides from us. What should we avoid touching?**

Avoid clearing or re-attesting any attestation made before your comment-blocking data-handling settings applied, because it might carry a hidden comment. A hidden comment is a written answer that Anthropic still stores but the Security posture page in claude.ai no longer displays. Clearing the attestation deletes that comment. Attesting to the control again is risky too: the page usually refuses the save to protect the comment, but if the save is not refused, it can delete the comment. Since you might need those notes, contact your Anthropic account team before taking either action.